**Agents for Amazon Bedrock and Claude's role as an agent**

Amazon Bedrock is the fully managed service through which Amazon Web Services (AWS) customers get secure cloud access to foundation models and to tools for building generative AI applications. One item on its roadmap in September 2023 was Agents for Amazon Bedrock. Anthropic's announcement of September 28, 2023 described the feature as available in preview and said that Anthropic's team had been instrumental in its development.

The mechanism was API calls. Agents for Amazon Bedrock could orchestrate such calls and perform them, using AWS Lambda functions to do so. Anthropic said that through this feature Claude could take on a more expanded role as an agent, and it listed five things that the role covered, without naming a particular Claude model version:

1. Understanding user requests.
2. Breaking complex tasks down into multiple steps.
3. Carrying on conversations to collect additional details.
4. Looking up information.
5. Taking actions to fulfill requests.

Anthropic illustrated the idea with an e-commerce app whose chat assistant is built with Claude. Querying product inventory is the baseline in this example. With Agents for Amazon Bedrock, Anthropic said, the assistant can go further: it can help customers update their orders, it can help them make exchanges, and it can look up relevant user manuals.